**Any Claude customer can script Bundle repo changes, I assume? What do I call?**

No: the Claude Tag API is in beta and available to Claude Enterprise organizations only. If yours is one, use the Bundle repositories endpoints, which get and update the GitHub repositories of a Claude Tag Bundle. You need the Bundle's `capp_` ID and an Enterprise Admin API key in `ANTHROPIC_API_KEY`, with `read:claude_tag` to read and `write:claude_tag` to change. In the Python SDK:

```python
client = anthropic.Anthropic()

result = client.beta.organization.claude_tag.bundles.repositories.retrieve(
    "capp_011CZkZjLP1cWxj5EtMmdgbq"
)

result = client.beta.organization.claude_tag.bundles.repositories.update(
    "capp_011CZkZjLP1cWxj5EtMmdgbq",
    repositories=["acme-labs/*", "acme/api", "acme/web"],
)
```

An update replaces each list you send and keeps the other, so any repository left out of a list you send is removed.